After giving Anthropic access to her team's Google Cloud key, a developer of a meeting-notes app built on Claude opens Cloud Logging to see when the key gets used. She finds no record of it.

With customer-managed encryption keys (CMEK) on Google Cloud KMS, the record of Anthropic's use of the key comes from Cloud KMS Data Access audit logs. These logs are off by default, which fits the empty view she is seeing.

She needs to turn on Data Access audit logs for Cloud KMS, both Data Read and Data Write. With them on, Cloud Logging records Anthropic's use of the key. Google explains the configuration at `https://docs.cloud.google.com/logging/docs/audit/configure-data-access`.

Turning the logs on is one of the Google Cloud prerequisites for CMEK, so it belongs before the key is created and connected to Claude.